**New to Claude Code here. Its colors clash with my terminal. Where do I change them, and will that recolor my terminal window too?**

Run the `/theme` command inside Claude Code and pick a theme that suits your terminal. You can also choose one through the theme picker in `/config`. Either route changes Claude Code's own theme.

It won't recolor your terminal, though. The terminal's color scheme belongs to the terminal application, and Claude Code has no control over it. If you want a different scheme for the window itself, change it in the terminal application, then use `/theme` to choose the Claude Code theme that matches. The picker also has an auto option, which detects whether your terminal background is light or dark.